**What happens if I ask the alts brief something like "what if we added 10% private equity?"**

Claude declines to model it. Allocation simulations are out of scope for the alts-brief skill in Anthropic's Claude for Financial Advisors plugin, and the skill names that very question as an example. Claude is told to say that scenario modeling is outside this brief. The brief does compare the household's current alternatives percentage against its target, but that is a report on the holdings as they stand. A hypothetical change to the mix, such as adding private equity, is something the skill does not simulate.